**Q: Am I right that Runway doesn't train on enterprise customers' data?**

That's correct, according to Anthropic's case study on Runway, the company whose Runway Agent and Runway Ads products use Claude as their reasoning layer. No training on their data is one of three privacy standards the case study names for Runway's enterprise customers; the other two are zero data retention and GDPR compliance. The stated reason is that brands make some of their most sensitive assets in Runway. These standards are described for enterprise customers specifically.